`anthropic.NewClient()`, called with no arguments in the Anthropic Go SDK, creates a Claude API client that finds its credentials in the environment. It can use the `ANTHROPIC_API_KEY` variable, the `ANTHROPIC_AUTH_TOKEN` variable, or a profile created with `ant auth login`. This is the default form and the preferred one for local development, where a key should not be hardcoded.

```go
client := anthropic.NewClient()
```